Stray asterisks and dashes show up on a jigsaw puzzle shop's product pages, where Claude's descriptions of the box art are displayed as plain text. The developer wants a reference for what a reply to a picture looks like.

The sample response in Anthropic's Messages API vision example gives one. There `claude-opus-5-6` describes a sunset illustration in a single `text` block written in Markdown, with bold labels such as `**Sky & Sun:**` and dashed bullet lines. Shortened, it reads:

```json
{
  "type": "message",
  "role": "assistant",
  "content": [{"type": "text", "text": "This image is a beautiful minimalist/flat-design illustration..."}],
  "model": "claude-opus-5-6",
  "stop_reason": "end_turn",
  "stop_sequence": null,
  "usage": {"input_tokens": 1030, "output_tokens": 350}
}
```

The 1030 input and 350 output tokens belong to that one sample. The shop can render the Markdown or describe the desired format in the top-level `system` field, then check the returned text in code.